**Q: Experienced dev here, building on Claude with Vertex AI. I get that thinking blocks are signed, but why go to that trouble? It's only the model's notes.**

The notes matter more than they appear to. With extended thinking enabled, Claude writes its reasoning in a thinking block, and it relies heavily on that thinking content when generating responses. Altered thinking text would therefore be altered input to something Claude depends on, which makes preventing tampering crucial for safe and consistent behavior. The cryptographic signature in each thinking block, found under the `signature` key, is the safeguard. It ensures the thinking text hasn't been modified when you include the message in a later conversation turn, and signature validation fails if the text was changed.